**Q: I'm starting the Claude Academy course "Claude with Google Cloud's Vertex AI". What exact string do I pass as the model name, and do I have to type it in every cell?**

The course uses the model ID `claude-haiku-4-5@20251001`. You don't need to retype it. Store it once in a Python variable next to the Anthropic Python SDK's Vertex AI client:

```python
from anthropic import AnthropicVertex

client = AnthropicVertex(region="global", project_id="your-project-id")
model = "claude-haiku-4-5@20251001"
```

Later requests in the notebook then pass `model=model` to `client.messages.create`. Keep this model for the entire course, since newer models reject settings that later lessons teach, such as temperature and prefilled assistant messages.